**Example values in a Get Skill response**

The Get Skill endpoint of the Claude API (`GET /v1/skills/{skill_id}`) has an example response with concrete values. The top-level `type` is `"skill"`, while `source` is a nested object whose own `type` is `"custom"`. The `id` is `skill_01JAbcdefghijklmnopqrstuvw`, and `created_at` and `updated_at` both hold the timestamp `2024-10-30T23:58:27.427722Z`. An excerpt of that response:

```json
{
  "id": "skill_01JAbcdefghijklmnopqrstuvw",
  "created_at": "2024-10-30T23:58:27.427722Z",
  "source": {
    "type": "custom"
  },
  "type": "skill",
  "updated_at": "2024-10-30T23:58:27.427722Z"
}
```